Letting a second model take over after Claude Fable 5.2 refuses is an opt-in beta feature of the Claude API, and in PHP it comes down to two extra named arguments. One lists fallback models as arrays keyed by `'model'`; the other lists the beta header that enables server-side fallback.

```php
use Anthropic\Client;

$client = new Client();

$message = $client->beta->messages->create(
    model: 'claude-fable-5-2',
    maxTokens: 16000,
    messages: [['role' => 'user', 'content' => $question]],
    betas: ['server-side-fallback-2026-07-01'],
    fallbacks: [['model' => 'claude-opus-4-8']],
);
```

In the Anthropic PHP SDK, the method that receives `fallbacks:` and `betas:` is `$client->beta->messages->create()`.